Aiko's nightly job looks up many Zoom calls in a row. Sometimes Zoom tells it to slow down, and sometimes its login has gone stale. She wants to know how long to pause and when to renew credentials. The sample function `getMeetingWithRetry` in the partner-built Zoom plugin for Claude handles these two errors differently inside its retry loop:

```javascript
if (error.response?.status === 429) {
  const retryAfter = error.response.headers['retry-after'] || 1;
  await new Promise(r => setTimeout(r, retryAfter * 1000));
  continue;
}
if (error.response?.status === 401 && attempt < maxRetries) {
  await refreshAccessToken();
  continue;
}
```

An HTTP 429 rate-limit response means waiting the number of seconds in the `retry-after` header, or 1 second when the header is absent, and then retrying. An HTTP 401 triggers `refreshAccessToken()` and a retry, but only while the attempt number is below `maxRetries`, which defaults to 3. A 401 on the final attempt is thrown.